**How to deploy a Claude model in the new Microsoft Foundry portal**

These steps make a Claude model callable through Claude in Microsoft Foundry. They assume that you already have a Foundry resource and that the **New Foundry** toggle is on.

1. Sign in, select **Discover** in the upper-right navigation, then **Models** in the left pane. This opens the model catalog.
2. Search for the Claude model and select it. A model has one catalog entry no matter how many hosting options it supports.
3. On the model card, select **Deploy**, then **Custom settings**. The alternative, **Default settings**, configures the deployment as Hosted on Azure for any model offered in both hosting options (Hosted on Azure and Hosted on Anthropic).
4. If this is your first Claude deployment, review the Azure Marketplace terms, select an industry, and select **Agree and Proceed**. This subscribes you to the Azure Marketplace offer.
5. Set the deployment name. It starts as the model ID and can be edited now, but not after creation.
6. Expand **Model version settings**, open the **Model version** dropdown, and pick the version labeled with the hosting option you want. This setting is what decides hosting.
7. Choose a **Region scope**. **Global** is one choice. **Data Zone** applies when the deployment is hosted on Azure, and creates a US Data Zone Standard deployment that keeps inference within the United States.
8. Select **Deploy** and wait until provisioning completes.

To collect your connection details, select **Build**, then **Models**, and open the deployment. The **Details** tab lists the **Target URI**, which is your endpoint URL, and the **Key**, which is your API key.